A freelance bookkeeper named Tobias took on a new client who sells a quarterly box of stationery, a paid club membership and a few single notebooks. The client said everything ran through one platform, Subbly, and Tobias wanted to know what sort of platform would cover such a mix before he looked at the accounts.

One short description appears in the Subbly Ecommerce Toolkit, a plugin in the Claude marketplace that connects an AI assistant to Subbly. The plugin describes Subbly as "a subscription commerce platform for subscription boxes, memberships and one-time products." That wording matches the client's three lines of business: the quarterly stationery is a subscription box, the club is a membership, and the notebooks are one-time products. The description is the plugin's own and appears in its starting component, named subbly.